# Troubleshooting: requests that carry an on-demand `compaction` block

These entries cover Claude API conversations that use on-demand compaction (beta `compact-2026-09-04`), in which a signed `compaction` block stands in for summarized messages and the newer "kept" turns follow it.

**A 400 after the second compaction.** Count the `compaction` blocks in the request. More than one is rejected. The correct way to compact again is to send the `compaction` field on a request that begins with the current block, then send only the newest block from that point on, always in first position.

**The request builder adds `context_management` everywhere.** Remove it from any request that has the `compaction` field. The two must not travel in the same request.

**No error, but thinking became invalid and content is duplicated.** The history probably still contains summarized messages after the block. The API can accept such a request, so the summary and the original text are both sent. On a model with preserved thinking, thinking in the re-sent messages and in everything after them is invalidated. The application has to drop those messages itself.

**Kept turns lost their thinking once a reminder was added.** See where the `role: "system"` message sits. Between the block and the kept turns it breaks their thinking. Re-declared instructions belong on the first request that adopts the block, immediately after its new `user` turn, and remain there afterward.

**Effort changed after compaction.** A per-message effort level that was set inside the summarized messages is not carried over. The top-level `output_config.effort` applies, or the model default if the request sets none, until a later message chooses a level.